Twice this week, the developer of a community-theatre rehearsal scheduler has been forced back to the browser to sign in. Both times, her coding assistant had just run a terminal command against the Claude API from inside its restricted shell.

Claude Code's Bash sandbox explains it. `ant auth login`, in Anthropic's `ant` CLI, stores a short-lived token. With the sandbox on, a sandboxed call can't save a renewed token, and the user may then have to sign in again.

The workaround depends on timing. `ant auth status` shows an `expires` time. Once that time has passed, she types this into Claude Code herself, before any sandboxed `ant` call runs:

```
! ant models list
```

The `!` prefix runs the command outside the sandbox, away from the restriction on saving the renewed token.